**Planning a conversation with Claude**

Planning a conversation before starting it cuts down the back-and-forth messages needed with Claude, which helps a plan's usage limits go further. It comes down to three questions asked ahead of the first message. What specific information or assistance is needed? Can several related questions be combined into a single message? Is there background information that can be provided upfront? Answering these first means fewer exchanges are spent on filling in gaps.